Property managers using a maintenance app need a stop button for the agent that emails contractors, because it sometimes starts on the wrong building.

Wire the button to the `user.interrupt` event in Claude Managed Agents (beta). The event halts the model response at once, although a tool call that is already running can finish first. The session then goes `idle` and picks up again when you send the next message. One exception applies: a workflow run can keep the session `running`.

The button has two limits worth showing to users. Emails the agent already sent and changes it already made stay as they are, since an interrupt undoes nothing. An interrupt also ends no workflow run. If the agent has runs open, follow up with a `user.message` that asks the agent to stop them.